Claude prompt caching has one strict requirement: the start of the prompt must be byte-for-byte identical to a recent request. Meeting it brings significantly lower latency and cost. Breaking it removes those savings quietly. Unless cache diagnostics is enabled (the Claude API feature that compares consecutive requests), the sole sign of the break is that `usage.cache_read_input_tokens` falls to zero, and that figure gives no hint about which part of the prompt changed.